**Q: Moving from the Claude API to Microsoft Foundry next quarter, possibly Bedrock after that. Do we lose client-side fallback?**

You keep it on both. Client-side fallback is the Claude SDK middleware that retries a refused request on the next model in your list, and it's offered on seven platforms: Microsoft Foundry, Amazon Bedrock, Amazon Bedrock (bedrock-runtime), Claude Platform on AWS, Claude Models on Google Cloud (Anthropic managed), Claude Models on Google Cloud (Google managed), and the Claude API that you use today. The status is the same on all seven: beta. Wherever you end up, the feature applies only to the Messages API, and the middleware handles the SDK's beta Messages methods.